The file `ca.pem` holds the certificate of your own certificate authority when that authority signed a Model Context Protocol (MCP) host's certificate. Self-hosted Claude Managed Agents needs it first. Give `ca.pem` to your server, and only after that allow the host and apply that change. The way you provide the file differs between Kubernetes and Docker Compose installs.